Tomás manages a community theatre and uses Claude to draft rehearsal schedules. He noticed in his records that Anthropic's Privacy Policy had changed in early 2025, around when he began passing Claude's output to cast members, and he wondered what that revision had been about.

The revision was the one effective February 19, 2025. Anthropic described it as a set of minor updates to the Privacy Policy that clarified how users can use its services. The clarification included optional features, and Anthropic named two of them: integrating with other applications and sharing content with others. Tomás can read this summary, with its date, in the Anthropic Privacy Center article "Updates to our Privacy Policy", which lists the February 19, 2025 entry between those for December 17, 2024 and May 1, 2025.